Spreading an MCP tunnel stack over more than one VM for availability requires no per-host credentials, because the same token and certificates are valid on every replica. This holds for Docker Compose deployments of MCP tunnels on Claude Platform, which are in research preview. Each additional machine needs three things: its own copy of the deployment directory, the tunnel token in `TUNNEL_TOKEN`, and a start command. The directory to copy is `mcp-tunnel/`, and the start command is:

```bash
docker compose up -d
```